**Q: Setup for Claude Tag on-call triage: what do I hook up?**

Add Claude Tag to your on-call channel, then connect three things: monitoring, paging and the code host. Those connections support the investigation that an on-call engineer would otherwise do by hand, which is to establish whether an alert is real and what changed. After that, turn on proactive replies (the Respond automatically setting) so that Claude picks up each paging alert that tags @Claude, and send the job and the runbook once as a standing responsibility. What Claude can actually do through any tool connection in the channel depends on the access and permissions your admin gives it there.